**My script prints a Console link for a Managed Agents session I just created, and clicking it gives "Session not found". Did the session die? The link starts with `/workspaces/default/`.**

Check the workspace segment first. A trace link that uses `default` for a Claude Managed Agents session living in another workspace lands on exactly that "Session not found" page. The Anthropic Console won't redirect you to the right workspace automatically. Click the **Search workspaces** button on that page and it will locate the session.

To fix the script, replace `default` with the ID of the workspace your API key belongs to:

```
https://platform.claude.com/workspaces/{workspace}/agents/sessions/{session_id}
```

Keep `default` only when the key belongs to the organization's Default workspace. The session response carries no workspace field, so copy the ID from the Console URL bar or store it in config.